Each `session.usage` event holds the cumulative usage snapshot of a Claude Managed Agents (beta) session. Its contents are the `usage` object (token counts, server tool use, active time and list cost) and, only when the session has a budget, the `budget` as well. C# and Go name these `Usage` and `Budget`. The event shows up both on the session stream and in the session's event history, with the same snapshot in each place, so reading it replaces polling the session for totals.